**One container, two Anthropic secrets: which gets sent?**

Q: Our job container receives `ANTHROPIC_API_KEY` by default. I added `ANTHROPIC_AUTH_TOKEN` for a PHP script that connects our storage bucket. Can both stay?

A: Remove the API key for that script. When `ANTHROPIC_AUTH_TOKEN` and `ANTHROPIC_API_KEY` are both set, the Anthropic PHP SDK sends the API key, and so do the other Anthropic SDKs and the `ant` CLI. Customer-owned storage requests for Enterprise Frontier Safeguards (EFS, in beta) go to the Admin API and need the access token with the `org:admin` scope, so the key has to be out of the environment before the script starts:

```bash
unset ANTHROPIC_API_KEY
```

With only `ANTHROPIC_AUTH_TOKEN` left, the SDK sends your token. The account that owns the token also needs the admin role.